`ExitWorktree` is a Claude Code tool for leaving a session that was started with the `EnterWorktree` tool. It was added in version 2.1.72, released March 10, 2026. The same release restored the `model` parameter on the Agent tool, which allowed the model to be overridden for an individual invocation of that tool.